**Getting part of a custom Claude Code system prompt cached globally**

Global caching for the upper part of a custom system prompt was available in the SDK's array form before it reached the `--system-prompt` flag. That gap closed on September 17, 2026, with Claude Code 2.1.275. The improvement applied when the `--system-prompt` text contained a particular marker line, and it covered whatever came above that marker. Text meant for global caching therefore goes first, followed by this line:

```
__SYSTEM_PROMPT_DYNAMIC_BOUNDARY__
```